A product designer spent ten minutes composing a request in Claude Code, with a pasted error log and two screenshots. Her hand slipped, she pressed Ctrl+C, and the input box went blank. After an earlier accident of this kind she had started drafting in a separate editor.

Claude Code can bring the draft back. Version 2.1.288, released on October 2, 2026, added recovery for a prompt cleared with Ctrl+C: pressing Up on the empty prompt restored the draft, including pasted text and images.

The step is one key. While the prompt is still empty, she presses the Up arrow, and her wording returns together with the pasted log and both screenshots. The recovery is for a prompt cleared with Ctrl+C, and it works from the empty prompt. She can run `claude --version` to confirm that she has 2.1.288 or later.